A freelancer connecting Claude to a yoga studio's private scheduling server starts his containers, checks the logs immediately, and gets nothing back. He is about to regenerate every certificate. With the quickstart stack for MCP tunnels (research preview, Claude Platform), the first response to empty output is simpler: the containers take a few seconds to start, so he should run the log commands again.

```bash
docker compose logs mcp-proxy | grep "route configured"
docker compose logs cloudflared | grep "Registered tunnel connection"
```

A healthy stack gives specific counts. The `mcp-proxy` container logs one `route configured` line, for the `echo` route that points at the sample MCP server. The `cloudflared` container logs four `Registered tunnel connection` lines. One line from the first command and four from the second is the expected result before moving on to call the server from Claude.